**Case study: a signups dashboard over one week**

Marco leads growth at a software company and uses Claude Data, available on Pro, Max, Ultra, Team, and Enterprise plans, with his company's data warehouse connected.

**Monday.** He asks Claude how this week's signups compare with last month's. This is the kind of quick, exploratory question that Claude Data dashboards are made for. Claude writes a query for each chart, runs it against the warehouse, and builds the dashboard.

**Wednesday.** A teammate asks what time the dashboard updates each morning. Marco explains that there is no such time, because Claude doesn't refresh a dashboard on a schedule. A refresh happens when two things are true: someone opens the dashboard, and its data is due for a refresh. The **Refresh data** feature intelligently re-queries based on a specified interval and user access patterns. To learn how current a chart is, the teammate reads the last-refreshed time shown on it.

**Thursday.** One total seems high. Marco opens that chart's query, sees that it counts more accounts than he meant to include, and tells Claude what to change.

**Friday.** The dashboard shows that signups dipped, and Marco's director wants a thorough investigation of the causes. The question now needs deeper analysis than a dashboard is built for, so Marco sends the dashboard to another tool and carries on the work there.